A recruiting-tools founder hands over several past job descriptions, each paired with a shortlist he knows was good. He wonders whether his new agent will be tried on all of them at once.

Under Anthropic's launch-your-agent skill for Claude Code, it won't be at first. The eval cases gathered during the interview are collected into `evals/`, the golden set, with one folder per test case holding an `input.*` file plus `expected.md` or a known-good artifact. Case 1 becomes the input for v0, the first version launched on Claude Managed Agents. The rest are held back.

His first example therefore drives the initial run, and grading compares the output with that case's known-good answer. The held-back cases come out only once an agent version passes, when `run-evals.sh` fires them against the winning version.